Halfway through a conversation, a coworking-space app learns which branch a member belongs to and tries to attach that label to the running agent session. The update returns a `400` error.

The app uses a self-hosted Claude Managed Agents server, and this server forwards certain session metadata keys, including the branch key, to get short-lived gateway tokens. Forwarded keys can't change after the session exists. An update that adds, changes, or removes one returns `400`, and this app's update adds one.

The developer should reorder the flow: look up the member's branch first, then set the key when creating the session. Later update calls must leave every forwarded key alone. The restriction concerns keys that the server forwards for gateway tokens, so the developer needs to know which keys those are.